**The Scope filter in Claude Tag's Network events tab**

The Scope filter is a control on the Network events tab of Claude Tag's Activity page. The Claude Code 2.1.323 release added it on November 12, 2026. With the filter, admins can download the events of one scope instead of the events of the whole organization.